**Hitting your usage tier's cap while billing customers**

Your organization's usage tier comes with a monthly spend cap, and reaching it blocks Claude API requests even in the linked billing beta, where customers' organizations pay. A retry loop won't get through, nor will making your own organization the payer. What remains is asking for a higher monthly cap or waiting for the start of the next month in UTC. The response that signals this state is HTTP 429 with `enforced_spend_limit_reached`.